The Drift check is a required weekly part of the handoff in the `handoff` skill of Anthropic's On-Call Kit. Claude is told to flag any binding in `STACK.md` (the file mapping capabilities to connected tools) that failed or returned a 403 during the week, any reference file whose first-checks cite a tool or query that no longer responds, and signs in the `deploys` feed or announcement channels that infrastructure changed under the playbooks: a migration completed, a tool replaced, a service renamed. It also compares the routine registry, the "Standing work" canvas, with the channel's actual routines, fixes the registry, and flags any routine never registered.